A bill can rise while the extra model sits unused. Per-question cost on GPQA Diamond went up 25% for Claude Sonnet 5.5 (`high`) and 12% for Claude Haiku 5.5 (`medium`) once Claude Opus 5.5 was available for guidance, although across two runs each of 198 questions they never asked it anything. No system prompt had requested consultations. The feature in this Anthropic measurement was the advisor tool, a beta feature of the Claude API that cannot help unless the executor model calls it.